`ANTHROPIC_API_KEY` is the environment variable from which Anthropic's Plugins API examples read the Enterprise Admin API key, as in this Python client setup, which contains no key in the code:

```python
client = anthropic.Anthropic()
```

The key belongs to the Claude Enterprise organization, not to the individual who created it, and it continues to work once that person has left. It should not be shared, and it should not be checked into source control.